**Which SDK method handles Sign in with Claude?**

*I figured Anthropic's Python SDK would have a helper for the login flow, but I can't find one. Am I missing an import?*

You aren't missing anything: no SDK covers `auth.claude.com`. A back end implementing Sign in with Claude, which is in beta, calls that host directly over HTTP. Anthropic's Python example relies on two libraries. `httpx` makes the requests, and `authlib` supplies `create_s256_code_challenge`, which hashes the code verifier into the challenge for Proof Key for Code Exchange (PKCE):

```python
# Needs httpx and authlib
import secrets

import httpx
from authlib.oauth2.rfc7636 import create_s256_code_challenge

AUTH = "https://auth.claude.com"

code_verifier = secrets.token_urlsafe(64)
code_challenge = create_s256_code_challenge(code_verifier)
```

The helper lives in the `authlib.oauth2.rfc7636` module.